The `/matter-intake` skill, part of the litigation-legal plugin in Anthropic's claude-for-legal GitHub repository, runs a single uniform intake for each new litigation matter. That intake covers ten topics: identification, conflicts check, source (how the matter arrived), risk triage, materiality, outside counsel, internal owners, legal hold, key dates and initial posture. The same set of questions applies to every matter entering an in-house counsel's portfolio.